**Q: Before I pick a tool for my Claude project, what's the one distinction I should understand?**

Work out who will run the loop. With the `ant` CLI, an Anthropic client SDK, or one of Anthropic's framework libraries, you call the Claude API yourself: your code sends each request and deals with each response. Claude Code, the Claude Agent SDK, and Claude Managed Agents sit a level higher, and they supply the agent loop, the tool execution, and the runtime for you. A script that summarizes one support ticket per request fits the first group. If you want the loop and the running of tools provided instead of writing them yourself, choose from the second group.